# Zoho Books Close: Connector Reads Compared with Exports

Anthropic's small-business plugin includes a month-end-prep skill that can close a Zoho Books ledger with or without the Zoho Books connector. The two paths gather their material differently.

| Need | Connector working | Zoho Books not connected |
|---|---|---|
| Profit and Loss | Export, since the connector has no P&L endpoint | Export |
| The month's activity | `list_invoices`, `list_expenses`, `list_purchase_orders` | Account Transactions report, all accounts, for the month |
| Bank statement | Uploaded by the owner | Export |
| Uncategorised count | `uncategorized_transactions` from `list_bank_accounts` | Banking screen in Zoho Books |

On the connected path, the care goes into reading complete data. The skill's Zoho Books reference notes that `per_page` has a default of 10 and a ceiling of 200 on invoices, so Claude is told to set the value and to page on `has_more_page`. Where only a sum is wanted, `response_option=3` returns the count and totals alone, which is cheaper than listing every document.

On the disconnected path, the care goes into asking for the right files. Claude requests three exports from the owner: the Profit and Loss report, the Account Transactions report and the bank statement. The count of uncategorised transactions, meaning bank-feed lines not yet coded, is not one of the three. Since it is read from the Banking screen, Claude either asks for it as a fourth item or records in the close packet that it was not available.